`fs.readFileSync("./sample.png")`, given a bare relative path, reads a file relative to the current working directory (cwd). This is the form to use in an ES module (ESM) TypeScript project when a Claude API request needs a cwd-relative file. A file located relative to the script calls for a different approach: compute the script's directory from `import.meta.url`, since `__dirname` is undefined in ES modules.

```typescript
const image = fs.readFileSync("./sample.png"); // cwd-relative
const here = path.dirname(fileURLToPath(import.meta.url)); // script's directory
```